A developer deciding where a cached prefix should end in a Claude API request has a wide choice of positions but a small budget. The marker can sit on a tool definition, on a text block of the system prompt, or inside messages on a `document`, `tool_result`, `tool_use`, `image` or `text` block. No more than four such markers fit in one request. Each one is a `cache_control` breakpoint, written `"cache_control": {"type": "ephemeral"}` on the chosen block.